**Flat hash or nested? I have about ten OAuth values for a Claude Managed Agents vault credential and no idea how Ruby wants them arranged.**

Nested, in three levels. This is the `auth` hash of an `mcp_oauth` credential, passed to the beta call `client.beta.vaults.credentials.create`:

```ruby
auth = {
  type: "mcp_oauth",
  mcp_server_url: "https://mcp.slack.com/mcp",
  access_token: "xoxp-...",
  expires_at: "2026-04-15T00:00:00Z",
  refresh: {
    token_endpoint: "https://slack.com/api/oauth.v2.access",
    client_id: "1234567890.0987654321",
    scope: "channels:read chat:write",
    refresh_token: "xoxe-1-...",
    token_endpoint_auth: {
      type: "client_secret_post",
      client_secret: "abc123..."
    }
  }
}
```

The outer level has `type`, `mcp_server_url`, `access_token`, `expires_at` and `refresh`. One step in, `refresh` has `token_endpoint`, `client_id`, `scope`, `refresh_token` and `token_endpoint_auth`. The innermost hash, `token_endpoint_auth`, has its own `type` and the `client_secret`.